A genealogy service lets hobbyists launch an ancestor search on Claude Managed Agents, and the founder wants each search to halt at about five dollars until the customer agrees to continue.

A session budget does this. It is a dollar cap on one session's list cost, which the platform meters for tokens, web searches and session running time. The amount is given in cents, so "500" means $5.

When spending reaches the cap, or a fraction past it, the session pauses with `stop_reason: budget_reached`. The final charge can therefore land slightly above the amount set. The application can watch for that stop reason, show the customer a "keep searching?" prompt and, on approval, raise the budget. Raising the budget resumes the paused session.